**With `--format raw`, my `ant` list command stopped fetching later pages, and my `--transform` path fails. All I wanted was unquoted strings. Why?**

You picked the wrong one of two similarly named options in the `ant` CLI. `--format raw` prints the response body's raw JSON bytes and does not auto-paginate. On a list endpoint it also runs `--transform` against the pagination envelope, the wrapper around the items, rather than against each item. A path written for one item may match nothing there, and in that case the command exits with code 1.

The option that strips JSON quotes from string results, the way `jq -r` does, is `--raw-output`. With it, the transform still runs per item (agents are in beta):

```bash
ant beta:agents list --transform name --raw-output
```